A `workspace_policy_violation` response can come back from an Admin API request that detaches a customer-owned bucket in Enterprise Frontier Safeguards (EFS, in beta). Either of two organization policy requirements can trigger it: customer-owned storage is required, or Anthropic Human Review is required to be off. Update the policy before you detach. Separately, Anthropic can refuse a detach after which Anthropic Human Review would remain off, so include `human_review` set to `{"type": "enabled"}` in the request's `inference_data_privacy`.